Late in a long run, a combinatorialist sees that a worker has finally written out a complete proof, but only one independent check of it exists. He asks whether the run ends immediately. In the math-proof plugin's siege skill (`/math-proof:siege`), from round MIN_ROUNDS on the judge sub-agent may conclude whenever the material in hand fully establishes the [GOAL] claim, the run's headline statement. The exception covers his case: a complete written proof certified by fewer than two verify queries needs one audit wave first, and then the judge concludes. In the step that composes those verify queries, the ledger must already record the goal as "PROVED: [GOAL] …" or "REFUTED: [GOAL] …", with nothing between status word and tag. Pending certification needs no mark, since [AUDIT] lines record certification.